**Tool search and `tool_reference` blocks**

Tool search lets a model on the Claude API discover tools during a conversation, and it does so without breaking prompt caching. Tools deferred with `defer_loading` are not included in the system-prompt prefix. Once the model discovers one through tool search, its definition is appended inline to the conversation history as a `tool_reference` block. Since the prefix is untouched, the prefix cache is preserved. An application can begin with a small cached set of always-loaded tools and keep the same cache hit on every turn while more tools are discovered as needed.